**`items.auth.mcp_oauth`**

`items.auth.mcp_oauth` is a read-only nested attribute of `anthropic_beta_vault_credentials`, the data source in the public beta Anthropic Terraform provider that lists a vault's credentials. `mcp_server_url` is a String marked Sensitive, holding the URL of the MCP server that the credential authenticates against. `expires_at` gives the access token's expiry in RFC 3339 and is absent if the expiry isn't known. `refresh` holds the refresh token configuration, if the credential supports token refresh.

```text
items.auth.mcp_oauth.mcp_server_url
items.auth.mcp_oauth.expires_at
items.auth.mcp_oauth.refresh
```